**"Active (legacy)" looks like a contradiction to me. Which one is Claude Sonnet 5?**

Both words apply, and together they form the model's lifecycle status. Claude Sonnet 5 is still available for use, while the role of current Sonnet model now belongs to Claude Sonnet 5.6. Two dates frame the status. The model was released on June 30, 2026, and its retirement will come no sooner than June 30, 2027. Notice that the second date is an earliest possible point, not an announced shutdown day. Since the model is legacy, you should consider migrating to Claude Sonnet 5.6 even though `claude-sonnet-5` remains usable.